The `go` entry under `packages` in a Claude Managed Agents (beta) cloud environment is processed before the agent has any chance to set `GOPRIVATE` or `GONOSUMDB`. Those two Go settings skip verification against `sum.golang.org` for trusted hosts, and `limited` networking calls for them when a module's host is outside Anthropic's list of well-known public module hosts. Such a module should be installed during the session. A module on a well-known host like `golang.org` fits in `packages`, as in Python:

```python
environment = client.beta.environments.create(
    name="go-dev",
    config={
        "type": "cloud",
        "packages": {"go": ["golang.org/x/tools/cmd/goimports@latest"]},
        "networking": {"type": "limited", "allow_package_managers": True},
    },
)
```